**Q: Does `https://` in front of the audience matter? My federation rule for the MCP tunnel Helm chart has it, and surely it's the same host either way.**

It matters. The audience in your Workload Identity Federation rule and the audience the chart uses must match byte-for-byte, or authentication fails. The defaults disagree: the Anthropic Helm chart for MCP tunnels (research preview on Claude Platform) uses `api.anthropic.com` with no scheme, while the Claude Console's federation-rule form suggests `https://api.anthropic.com`.

Change one side. You can edit the rule so its audience is `api.anthropic.com`, or keep your rule and override the chart in `values.yaml`:

```yaml
api:
  wif:
    audience: "https://api.anthropic.com"
```

Since your rule already includes the scheme, setting `api.wif.audience` this way brings the two into line.